The Claude Console let developers create an app for signing in with Claude without requesting access, as of December 16, 2026. Signing in with Claude is a beta feature through which users sign up or sign in with their Claude account. After creating the app, you tested it with up to 10 test users and then published it for review.